The cold-call-prep skill in the Law Student plugin of Anthropic's anthropics/claude-for-legal repository accepts one of three things as its argument: a case name, pasted case text, or a path to the reading. Its front matter states this as:

```
argument-hint: "[case name, or paste case text, or path to reading]"
```

The skill's description says to use it when the user says "prep for class tomorrow", "cold call [case]" or "what might [professor] ask on", or when the user points at assigned reading.